A helper function that prepares Claude batch requests in Go needs the right return type. Returning `anthropic.MessageNewParams` is the likely mistake, since it shares most of its fields with the correct struct. Sharing most fields does not make the two interchangeable, and not every field matches. For a request's `Params` in the Message Batches API, the Anthropic Go SDK requires `anthropic.MessageBatchNewParamsRequestParams`.

```go
func batchParams(prompt string) anthropic.MessageBatchNewParamsRequestParams {
    return anthropic.MessageBatchNewParamsRequestParams{
        Model:     "claude-opus-5-6",
        MaxTokens: 16000,
        Messages: []anthropic.MessageParam{
            anthropic.NewUserMessage(anthropic.NewTextBlock(prompt)),
        },
    }
}
```